`debug` and `info` are the values to give the `ANTHROPIC_LOG` environment variable in order to enable logging in the Anthropic Python SDK. Either setting turns on the SDK's log output for a program that calls the Claude API. The records are emitted through `logging`, the module in Python's standard library. The assignment is written `ANTHROPIC_LOG=debug` or `ANTHROPIC_LOG=info`.